**Configuring the Claude Python SDK 1.x without importing an HTTP library**

A timeout object or a proxied client can be set up in `anthropic` 1.x using names from the SDK alone, with neither `httpx` nor its fork `httpx2` imported:

```python
from anthropic import Anthropic, DefaultHttpxClient, Timeout

client = Anthropic(
    timeout=Timeout(60.0, connect=5.0),
    http_client=DefaultHttpxClient(proxy="http://proxy.example"),
)
```

These exports are built on `httpx2` already and did not change in the move from 0.x. Besides `Timeout` and `DefaultHttpxClient`, Anthropic's Python SDK offers `DefaultAsyncHttpxClient` and `DefaultAioHttpClient`. Favor them whenever doing so removes the HTTP import from a module.